`first_break_turn`, reported per conversation by `drop_block_probe.py`, is the value to compare against harness code when tracing a preserved-thinking break on the Claude API. Pair it with a client-side digest: a hash of the canonical `system`, the name-keyed `tools`, and `messages` up to each replayed thinking block. The request where that digest changed is the request after the edit, so the code that ran just before it is where to look.